**MCP server tool changes for a Claude directory connector**

An MCP server listed in the Claude directory gets new, changed, or removed tools when its developer deploys the change to the server itself. The directory listing is a separate matter. The tool names it displays count as listing details, so deploying the server is only half of the job: the developer also makes a listing edit to update those names, and a reviewer approves that edit.